Simple or detailed: a Python developer can express a Claude API timeout either way. The simple way is a float in seconds, so `20.0` sets a 20-second timeout. The detailed way assigns separate values through the keywords `connect`, `read` and `write`. In the Anthropic Python SDK, the class that takes those keywords is `anthropic.Timeout`.

```python
import anthropic

simple = anthropic.Anthropic(timeout=20.0)
detailed = anthropic.Anthropic(
    timeout=anthropic.Timeout(60.0, read=5.0, write=10.0, connect=2.0),
)
```